**Migration checklist: taking a self-hosted Managed Agents worker from the Claude API to Google Cloud**

Claude Managed Agents is in beta on the Claude API, on Claude Platform on AWS, and on Claude Models on Google Cloud (Anthropic managed). In a self-hosted environment, the worker is the process you run to claim work items and return tool results to sessions. On Google Cloud, you write that worker yourself, and it calls the Environments Work endpoints. Check these items before you move.

1. **Change how the worker authenticates.** Outside the cloud platforms, the environment service key, `ANTHROPIC_ENVIRONMENT_KEY`, authorizes the worker to poll the work queue and submit results. Once you use Managed Agents through a cloud platform, that platform's credentials take the key's place.

2. **Drop the workspace-per-tenant layout as a security control.** A service key is scoped to one environment's work queue, so a separate workspace and environment for each trust boundary limits what one key reaches. That reasoning does not carry over to Claude Models on Google Cloud (Anthropic managed). Splitting one project into several workspaces leaves the worker's reach unchanged.

3. **Count your untrusted workloads, and create that many projects.** The worker's IAM role applies to all workspaces in its Google Cloud project. The project is therefore the unit that separates untrusted workloads, and each such workload needs its own.

4. **Decide where tool calls execute.** Pick a place from which tool code can neither read the worker's cloud credentials nor contact the cloud metadata server. This item is not specific to Google Cloud. It holds on every cloud platform, including Claude Platform on AWS.